Several people often talk at once in Lena's online trivia night, and she wants a glowing border on whoever is loudest at the moment, with their name shown underneath.

The `active-speaker` event in the Zoom Video SDK for Web gives her that. It fires when the active speakers change, and its payload is an array rather than a single speaker. Every entry holds a `userId` (number) and a `displayName` (string). The array is sorted by volume with the loudest speaker first, so Lena needs no sorting of her own.

```typescript
client.on('active-speaker', (payload: {
  userId: number;
  displayName: string;
}[]) => {});
```

Her handler takes the first entry for the bright border and the name label, and gives the remaining entries a fainter highlight.